**Why the route to Claude changes your review options**

An organization can reach Claude through Claude Platform directly, through Claude Platform on AWS, or through Claude Models on Google Cloud (Anthropic managed). The route determines how Anthropic Human Review can be turned off. That setting governs whether Anthropic's approved reviewers may examine the findings of automated safety monitoring.

On Claude Platform, there are two ways. Enterprise Data Controls, a beta feature, turns review off while data stays on Anthropic-managed storage. Enterprise Frontier Safeguards (EFS) is for an organization that wants to supply the storage and perform the review itself. Eligible enterprise organizations on Claude Platform obtain the pair together: they accept the terms on the Claude Console's Programs page (platform.claude.com/settings/programs). The organization's agreement with Anthropic governs the Enterprise Data Controls beta, and examples of such an agreement are the Internal use only terms, the Commercial Terms of Service, and the Service Specific Terms.

On the two cloud routes, the choice narrows to one. EFS is the only means of turning review off on Claude Platform on AWS and on Claude Models on Google Cloud (Anthropic managed).

The route also matters for Claude Managed Agents. With review off, any one of these situations prevents sessions from running:

1. Claude Platform is reached through a cloud provider.
2. The workspace isn't using EFS for the organization's own purposes, either because it has no EFS or because it offers EFS to the organization's customers.
3. A user profile is attached to the workspace.

Two consequences follow. An EFS workspace reached through a cloud provider meets the first situation, so it can't run sessions. A workspace that turned review off through Enterprise Data Controls alone meets the second, so it can't run them either.